Several Claude Code sessions running at once need to be kept from colliding on files. A separate checkout on its own branch for each task solves that, and git calls such a checkout a worktree. Anthropic's AI-native SDLC playbook shows the setup with one session started for an authentication feature and a second, in another terminal, for a rate limit fix:

```
# first terminal
claude --worktree feature-auth

# second terminal
claude --worktree fix-rate-limit
```

The option that does this is `--worktree`, followed in these examples by a name for the task.